# Worked example: naming a Claude Code session from the prompt

This Python command hook for the `UserPromptSubmit` event gives an untitled session a name and tells Claude how many items were attached. Claude Code passes the event's JSON on stdin.

```python
import json, sys

data = json.load(sys.stdin)
lines = [l for l in data["prompt"].splitlines()
         if l.strip() and not l.startswith(("<pasted_content", "</pasted_content"))]
count = len(data.get("attachments", []))

out = {
    "hookEventName": "UserPromptSubmit",
    "additionalContext": f"Attachments sent with this prompt: {count}",
}
if "session_title" not in data and lines:
    out["sessionTitle"] = lines[0]
print(json.dumps({"hookSpecificOutput": out}))
```

**Input.** `prompt` holds the submitted text, with any `[Pasted text #N]` placeholder replaced by the pasted content. In sessions where Claude Code marks pasted text for Claude, `<pasted_content id="…">` and `</pasted_content id="…">` lines surround that content, so the script skips them. `session_title` is supplied when the session has a custom title. The `attachments` array exists on v2.1.348 or later and lists images and documents sent with the prompt, each with a `type` of `image` or `document` and possibly `media_type` and a saved image's `file_path`. Files referenced by path, such as with `@`, are not counted.

**Output.** `hookEventName`, `additionalContext` and `sessionTitle` sit inside `hookSpecificOutput`. A blocking version would add top-level `decision` and `reason` fields, and could put `"suppressOriginalPrompt": true` in `hookSpecificOutput` to keep the prompt text out of the block message.

**Result.** The script exits 0, `sessionTitle` names the session, and the `additionalContext` string is injected as a system reminder that opens with the hook's name. Plain text on stdout is the other way to add context. Neither one appears in the transcript, so check the debug log to confirm delivery.